**Visibility changes now, storage follows capture time**

Two different clocks affect a message from a Claude Enterprise session on a user's machine. What the Compliance API's local session endpoints return depends on the organization's present setting, and shortening it hides older activity immediately. How long the message is stored depends on the setting that applied on capture. An administrator who later picks a longer value will not recover anything already expired. The setting behind both clocks is the custom conversation retention period.